**Collecting Claude base model IDs into a Python list**

A script that needs the base ID of every Claude model on Amazon Bedrock, for instance to see whether `anthropic.claude-haiku-5-5` is among them, can get them with Boto3, an AWS SDK. The IDs sit under the `modelId` key of the entries in the response's `modelSummaries` list. That response comes from `list_foundation_models` with `byProvider="anthropic"`, called on a client whose `service_name` is `"bedrock"`.

```python
import boto3

bedrock = boto3.client(service_name="bedrock")
response = bedrock.list_foundation_models(byProvider="anthropic")

base_ids = [summary["modelId"] for summary in response["modelSummaries"]]
print("anthropic.claude-haiku-5-5" in base_ids)
```